Hana maintains a Python connector for a lab-notebook product and wants researchers to attach instrument exports from a Claude conversation. She has moved to the SDK's lower-level API and is unsure what shape her handlers should hand back.

For file uploads from Claude, which use the experimental MCP extension `io.modelcontextprotocol/files`, a server built on the low-level `Server` in `mcp` 2.3.0 returns its results as dictionaries. Each dictionary includes `resultType`, the field that says what kind of result it is: `"input_required"` for an upload request and `"complete"` for a finished result. Results of `tools/list` carry two more keys, `ttlMs` and `cacheScope`. Every `complete` result also needs a valid `content` list, as in this refusal:

```python
return {
    "resultType": "complete",
    "isError": True,
    "content": [{"type": "text", "text": "This tool doesn't take a file's data in the call."}],
}
```